Forwarding an unmatched `/` name to Claude as a normal message arrived in Claude Code in two steps. Cloud sessions and cloud scheduled tasks got it first; earlier, they had replied `Unknown command` as well. Other sessions outside the interactive terminal, such as `-p` runs and Agent SDK applications, followed one version later, while the interactive terminal still reports `Unknown command`. The cloud step came with v2.1.273 and the wider step with v2.1.274.